**Decision guide: archive, remove or add in Claude API Federation**

The Federation endpoints of the Claude API manage workload identity federation (WIF) through federation issuers, federation rules and the workspaces attached to a rule. The right call depends on which of these is changing.

**Is the target a federation issuer that should be archived?** Use the issuer's archive path with POST.

```
POST /v1/organizations/federation_issuers/{federation_issuer_id}/archive
```

**Is the target a whole federation rule?** Rules have their own archive path, also called with POST.

```
POST /v1/organizations/federation_rules/{federation_rule_id}/archive
```

**Should just one workspace come off a rule?** That operation is a removal rather than an archive, and it is the only Federation call made with DELETE.

```
DELETE /v1/organizations/federation_rules/{federation_rule_id}/workspaces/{workspace_id}
```

**Does a rule need another workspace?** Send POST to the rule's workspaces path.

```
POST /v1/organizations/federation_rules/{federation_rule_id}/workspaces
```

**Is it unclear which workspaces a rule has?** A GET request to that same path lists them.

```
GET /v1/organizations/federation_rules/{federation_rule_id}/workspaces
```

In short, archive applies to issuers and rules, while add, list and remove are the operations for a rule's workspaces.

**Which credential applies?** The answer is the same on every branch. The request must carry an OAuth access token with the `org:admin` scope, because Federation endpoints do not accept Admin API keys.